The eval-audit-and-sweep guide lists the minimum data to capture for each (cell, example) pair in a sweep, where a cell is one model and parameter combination. The fields are `passed`, a boolean from the judge; `input_tokens` and `output_tokens`, summed across all turns if the eval is agentic; and `agent_generation_seconds`, the sum of the agent's per-turn model generation time. The guide prefers that last figure to raw wall-clock time, which also captures retry backoff, user-simulator turns and tool execution and is therefore sensitive to how much parallelism the run was under.